Having submitted the organization form for a beekeeping-supply store's order assistant, the developer isn't sure the setup took. A teammate in chat is also asking for "the workspace thing" to put in a request header.

With Claude Platform on AWS, the Claude API platform accessed through an AWS account, the sign of success is on the service page in the AWS Console. Once Anthropic organization setup is complete, that page shows a sidebar with **Home**, **API keys**, **Quickstart** and **Workspaces**, and the AWS Console prompts for a workspace to be created.

After creating it, the developer finds the ID under **Workspaces** on that service page or in the Claude Console. It is recognizable by its format: `wrkspc_` followed by an alphanumeric identifier. That value is what the teammate needs for the `anthropic-workspace-id` header on inference and resource requests.